**Q: I keep running into two ways of describing an MCP server, `server.json` and something called a Server Card. Are these going to drift apart over time? I'd hate to build around one and get burned.**

Preventing that drift is a stated goal. The MCP Registry Working Group owns `server.json`, the standard format for a Model Context Protocol server's identity, packages, runtime configuration and capabilities. A separate Server Card Working Group owns the Server Card format. Among the success criteria in the Registry group's charter is that the `server.json` schema and the Server Card format are aligned with no unintentional divergence. The two groups coordinate to keep Server Card a coherent subset of `server.json`. The charter marks the alignment work as In Progress, targeted for Q2 2026.